**Claude Tag: "Couldn't check this channel just now"**

"Couldn't check this channel just now. Please try again in a moment." is a reply from Claude Tag, the Claude app in Slack. By default, an organization restricts Claude in channels that include Slack guest accounts, and under that restriction Claude checks each channel for guests before it replies. The message means the check failed briefly, so Claude declined to reply rather than guess. Mention Claude again, since the check usually passes on retry. Tell your admin if the same channel keeps hitting it.